**npm requirements for Claude Code plugins**

npm 7 or later became a requirement for Claude Code plugins installed from npm in version 2.1.354, released December 21, 2026. The release also set two conditions for anyone who uses a wrapper around the `npm` command. The wrapper has to pass on `NODE_OPTIONS`, and it has to stay in the same folder.